**What a reader would wrongly conclude from an unverified eval report**

A user of `/claude-api build-eval` is pointed at `.claude/hillclimb/<flow>/report.html`, where each case has a row linked to its transcript. They are not sent to `results.jsonl`, since that raw JSON is an implementation detail. Whatever the report displays is therefore what the user sees, and a display bug can turn into a false belief about the app. Four such beliefs are traced below for the claude-api skill's full viewer, the one produced by `build-report.mjs`.

*"The slower version is the better one."* Latency, cost and error rate improve as they fall. When the Summary chart or its colour scale presents one of them as higher-is-better, the first impression is the reverse of the truth. Each such metric has to read as lower-is-better.

*"These runs cost nothing."* A perf column holding only `$0.000` or `0` is a sign that the runner, the script executing the app on each input, did not emit the field.

*"Only the baseline was ever run."* A header saying "1 variant" after a baseline and one more variant were run points at a directory name. Anything not called `baseline` or `v<N>` is passed over without a warning. Rename the directory and rebuild.

*"This many digits must be intended."* A y-axis tick such as `6.838607594936709` shows that a formatter is missing. Ticks on the Summary chart should be short numbers.

Opening the report before handing it over is how these bugs get caught. That inspection is for whoever built the report and does not need narrating to the user.